**`TextBlock.Citations`: one field per block of the answer**

`TextBlock.Citations`, in the Anthropic Go SDK, carries the text that Claude cited from the `search_result` blocks in a request. A `search_result` block is a retrieved passage that the application supplies. The cited text is attached per text block, so code that inspects a Claude API response checks the field on every `anthropic.TextBlock` in `response.Content`, not only on the first.

```go
for _, block := range response.Content {
    switch variant := block.AsAny().(type) {
    case anthropic.TextBlock:
        fmt.Println(variant.Text)
        fmt.Printf("%+v\n", variant.Citations)
    }
}
```